**Reusing the work done on a fixed set of tools**

An application that passes Claude the same tool definitions on each request can have the processing of those definitions cached. Take a Python list of three tools: two existing schemas followed by `set_reminder`. Marking the final entry caches all three, provided that the content reaches the model's minimum cacheable length:

```python
tools = [add_duration_to_datetime_schema,
         get_current_datetime_schema,
         {"name": "set_reminder",
          "description": "Sets a reminder...",
          "input_schema": { ... },  # abbreviated
          "cache_control": {"type": "ephemeral"}}]
```

The `cache_control` key inside that tool's schema is the cache breakpoint that Claude's prompt caching looks for.